A Claude Code plugin called `official-claude-tools` fails validation because `official` sits beside `claude`, and the same holds for `official` beside `anthropic`. Names prefixed with `claude-`, `anthropic-`, `anthropics-`, or `cc-plugin-` fail too, as do the exact names `claude`, `anthropic`, `anthropics`, `claude-code`, and `claude-mods`. Changing the capitalization or repeating a separator doesn't avoid the check, since case is ignored and any run of separators is treated as one. For all of these, `claude plugin validate` prints the error `Plugin name "<name>" is reserved: it passes as one of Anthropic's own`.